Moving into a new role in the Model Context Protocol (MCP) project begins with an issue, opened by either the candidate or a sponsor from the nomination template, that links to qualifying contributions and includes confirmations from sponsors. Seven days are then set aside for community input. After that, whoever has authority to approve the role makes the decision, and a successful candidate is given access and onboarded. Nomination, Community Review, Decision and Onboarding are the names that SEP-2148 (MCP Contributor Ladder, created 2026-01-15) gives these four steps.